A software engineer at an insurer is weighing a move to an asset manager and wants to know what the programmers there do with AI, and who ends up using what they make.

At T. Rowe Price, the answer is tool building with Claude Code. The firm's developers work with Claude Code to build and improve tools that support its investment teams and its operating teams, so the work covers both new tools and better versions of existing ones. Tool building is one of three areas of the investment process where T. Rowe Price uses Claude, according to the firm's September 10, 2026 announcement with Anthropic. The other two, research and multi-step processes, are handled by investment professionals and teams working with Claude Cowork rather than Claude Code.